A newly created tunnel that is missing from the agent MCP server picker in the Claude Console may simply lack a trust anchor. Anthropic needs something to verify against when it makes the inner TLS connection to your proxy, and without it the MCP tunnel takes no connections either. What's needed is an active CA certificate registered on the tunnel, and both restrictions last until one is in place. This applies to MCP tunnels on Claude Platform, which are in research preview.